Some Python code builds its own timeout, transport or limits objects and passes them to the Claude API client. With `anthropic` 1.0 or later, the package those objects come from matters: anything created by `httpx` is rejected, or the failure appears only when a request is made. The objects have to come from `httpx2`, the library the Anthropic SDK is built on. An aliased import keeps the familiar `httpx` name in the code, and it is written `import httpx2 as httpx`.